**Q: Getting an MCP app into the Claude connector directory: what gets checked?**

The connector-directory submission checklist in the `build-mcp-app` skill, part of the `mcp-server-dev` plugin in anthropics/claude-plugins-official, covers eight areas:

1. Auth
2. Tool annotations
3. Tool names
4. Widget layout
5. Theming
6. External links
7. Helper tools
8. Screenshots

Three of them (annotations, names and helper tools) concern the tools your server exposes. Layout, theming and external links concern the widget, which is the interactive UI that an MCP app renders inline in chat. Auth covers how clients connect, and screenshots cover the images sent with the submission. The checklist lives in `directory-checklist.md`, applies to remote MCP apps, and describes every item as a hard review criterion.